**Tracing a whole tool loop under one span of your own**

To capture a question, its Claude requests and its tool calls in a single OpenTelemetry trace with the Claude Python SDK, open your own span first, using your OpenTelemetry `tracer`. Inside that span, create a tool runner and let it finish the loop, which returns Claude's last message. The function Claude may call needs the `@beta_tool` decorator, the runner comes from `client.beta.messages.tool_runner()`, and `runner.until_done()` completes it. SDK tracing is in beta.

```python
import json
from anthropic import beta_tool

@beta_tool
def get_weather(city: str) -> str:
    """Get the current weather for a city."""
    return json.dumps({"city": city, "temp_c": 18, "conditions": "fog"})

with tracer.start_as_current_span("weather_question"):
    runner = client.beta.messages.tool_runner(
        model="claude-sonnet-5-5",
        max_tokens=500,
        tools=[get_weather],
        messages=[{"role": "user", "content": "Weather in San Francisco? One sentence."}],
    )
    final = runner.until_done()
print("Claude:", final.content[-1].text)
```